**Code review: a Python lookup table for async tools on AWS**

A pull request adds a table that decides when an agent may use async tools, the Messages API feature for answering a slow custom tool call at once and delivering its result later. The author covered all of AWS with one entry:

```python
ASYNC_TOOL_MODELS = {
    "AWS": [
        "Claude Fable 5.2", "Claude Fable 5.1", "Claude Fable 5",
        "Claude Opus 5.6", "Claude Opus 5.5", "Claude Opus 5", "Claude Opus 4.8",
        "Claude Sonnet 5.6", "Claude Sonnet 5.5", "Claude Sonnet 5",
        "Claude Haiku 5.5",
    ],
}
```

**Comment 1: rename the key.** These 11 names are correct, but only for Claude Platform on AWS. The two Bedrock offerings need entries of their own.

**Comment 2: add Amazon Bedrock.** It has 10 models: Claude Fable 5.1 and 5; Claude Mythos 5.1 and 5; Claude Opus 5.5, 5 and 4.8; Claude Sonnet 5.5 and 5; and Claude Haiku 5.5. As written, the table would approve Claude Opus 5.6 there, which isn't listed, and reject Claude Mythos 5.1, which is.

**Comment 3: add Amazon Bedrock (bedrock-runtime).** Its list is 13 long: Claude Fable 5.2, 5.1 and 5; Claude Mythos 5.2 and 5.1; Claude Opus 5.6, 5.5, 5 and 4.8; Claude Sonnet 5.6, 5.5 and 5; and Claude Haiku 5.5.

**Comment 4: don't derive one Bedrock entry from the other.** Neither list contains the other. Of the two, bedrock-runtime alone has Claude Fable 5.2, Claude Mythos 5.2, Claude Opus 5.6 and Claude Sonnet 5.6, while Claude Mythos 5 appears under Amazon Bedrock alone.

**Comment 5: a model name isn't enough for bedrock-runtime.** Async tools there require InvokeModel. The check should also return false for Converse and for AWS GovCloud, whichever model is named.